Porting Go code from a fixed reasoning budget to adaptive thinking, where Claude decides when and how much to reason, takes more than renaming a function. The budget form on older Claude API models is a helper call, while the adaptive form for Claude 4.6+ models is a struct literal holding a pointer. The Anthropic Go SDK ships the first helper and has no `ThinkingConfigParamOfAdaptive`.

```go
// budget-based, older models: helper function
Thinking: anthropic.ThinkingConfigParamOfEnabled(2048),

// adaptive: struct literal (adaptive is an anthropic.ThinkingConfigAdaptiveParam)
Thinking: anthropic.ThinkingConfigParamUnion{OfAdaptive: &adaptive},
```